A home renovation planner on `claude-fable-5-2` writes its own summary of old turns when a chat grows long. The developer is considering leaving `"drop_block"` on for all Claude API traffic forever, so that nobody sees the 400 error about a thinking block "bound to a different conversation."

The value goes in `thinking.block_binding.prefix_mismatch_behavior`, needs the beta header `anthropic-beta: thinking-binding-controls-2026-08-01`, and makes preserved thinking drop blocks invalidated by a change to earlier content. It fits two situations. One is keeping existing conversations going while they hold a change that is being fixed. The other is a planned drop, such as after the planner's own summary.

It shouldn't stay on to hide a change that the code keeps making, because a change on every turn repeats the cost increase. Once the invalid blocks are out of a conversation's history, the developer can stop sending it.